A new general counsel has joined Arjun's company with a stricter view of risk than her predecessor. Arjun, who is product counsel, sees that draft launch reviews still wave through items she would stop.

The cause lies in the risk calibration table of the Product Counsel Plugin, from Anthropic's claude-for-legal repository. The table captures what the company blocks and what it lets through, and every other skill reads from it. The plugin's README warns: "The calibration table is the whole thing. If it's wrong, every review is wrong."

The README advises re-running setup when the company's risk posture changes, and its examples are a new regulator, a new consent decree or a new GC. Arjun's situation is the third, so he runs the setup interview again:

```
/product-legal:cold-start-interview
```